A finance student writing a term paper wants to try one idea on a coin, a currency pair and a stock, then look closely at each result. The TextToQuant plugin lets him run and rerun backtests, which are tests of a strategy on real market data, from Claude across crypto, forex and equities. After a run he can see the full report. It contains a price chart with trade markers, equity and drawdown, a trade ledger, Monte Carlo and the metrics board. Because runs can be repeated, he can run the test again and read a fresh report, using the chart to see where trades fell and the ledger to go through them.